Thirty dollars to write a million tokens to the 1-hour prompt cache is the top cache write price among Claude models. The same price level is also the highest for 5-minute cache writes ($18.75), cache hits ($1.50), base input ($15) and output ($75) per million tokens. It applies to two retired models with cloud exceptions. Claude Models on Google Cloud (Google managed) still has both of them, Claude Opus 4 and Claude Opus 4.1, and Bedrock still has Claude Opus 4.1.